The export zip file that Claude Desktop on third-party (3P) creates for a move to a new device isn't encrypted. Anyone who opens it can read the user's data, including any passwords or API keys written in that data. The user should keep the file private, copy it to the new device only in a way that the organization allows, and delete every copy when it is no longer needed.